**`raise ValueError("Too many attendees (max 10)")`: same line, two ways of catching it**

This statement enforces a ten-person limit in an example Python calendar agent on the Claude API. It appears in the hand-written `run_tool` dispatcher and again in the `@beta_tool` version of `create_calendar_event`:

```python
if attendees and len(attendees) > 10:
    raise ValueError("Too many attendees (max 10)")
```

What differs is who handles the exception. A manual loop has to catch it and set `is_error`, the failure flag on a `tool_result` block. Under the beta tool runner, `client.beta.messages.tool_runner()`, that error wrapping takes place internally.